`audience`, inside a federation rule's `match` block, must be identical to the `aud` claim of the Microsoft Entra token presented to the Claude API through Workload Identity Federation. A v2.0 token carries the client ID of the audience app registration (`<APP_ID>`). A v1.0 token carries the identifier URI passed as `resource`, for example `api://<APP_ID>`. Pinning the exact decoded value makes the rule reject tokens issued for other applications. This `match` block is for v2.0 tokens:

```json
{
  "match": {
    "audience": "<APP_ID>",
    "claims": {
      "oid": "9f8e7d6c-1a2b-3c4d-5e6f-...",
      "tid": "<TENANT_ID>"
    }
  }
}
```